**One of our analysts says a model she wants isn't in her model picker. We're on Claude Enterprise with custom roles. Where should I look?**

There are two possible causes. Either the model is disabled at the organization level, which you can check in Organization settings > Models, or none of her custom roles grant that model. An organization-level disable affects everyone, including Owners and Admins, so if they can't see the model either, start with that page. If the model is enabled for the organization, review the custom roles assigned to her groups. Because permissions are additive, one role that grants the model is enough for it to appear in her picker.